A clinical research fellow named Tobias has never used an AI tool for work, and his free time comes in scraps of a few minutes between ward rounds. He assumes that any training would expect programming skills and long evenings. AI Fluency for Scientists (beta), a course on Claude Academy, suits his situation. It is written for working scientists in the life sciences, whether they work at the bench, in computational research or in clinical research, and it requires no AI experience. Each lesson runs 2 to 7 minutes, so Tobias can finish one during a short break. Most of the lessons are hands-on exercises carried out in Claude, so he should have Claude open and expect to type prompts as he goes.